**Q: In Anthropic's Compliance API, I assumed the settings endpoint is also where you check an organization's security controls and their results. Is it one call for both?**

No, the Compliance API has a separate endpoint for each:

```
GET /v1/compliance/organizations/{organization_id}/settings
GET /v1/compliance/organizations/{organization_id}/security_posture
```

The `settings` route retrieves the effective settings for an organization. The `security_posture` route is the one documented to get an organization's security controls and their current results. Both take the organization in the path under the placeholder `{organization_id}`, whereas the users and roles routes write their placeholder as `{org_uuid}`.